Walking through the code path is one of Anthropic's rules for vulnerability reports, given in "Preparing your security program for AI-accelerated offense." The reporter shows three points in the code: where the input enters, where it is mishandled, and where the consequence occurs. According to Anthropic, "This is the part that distinguishes a real finding from a pattern match."